Olu manages software for an architecture practice where project coordinators hand multi-step chores to Claude in the Desktop app. He learned that this tab is built on the same engine as the developers' coding tool and assumed that the policies he set in the claude.ai admin console would carry over.

The tab is Cowork, the agentic-work tab in the Claude Desktop app. Its sessions do run on Claude Code, but by design Cowork does not receive server-managed settings from the claude.ai admin console.

The model allowlist has a separate route. claude.ai can apply the `availableModels` list from those settings to Cowork, and the plan decides whether it does. On Team plans, claude.ai applies a non-empty list to Cowork. On Enterprise plans, it stopped applying the list to Cowork sessions on November 30, 2026. Olu should confirm his plan before counting on the list to limit Cowork.